Ninety seconds is the time a small business owner should need to read an email digest, according to one skill in Anthropic's Small Business plugin. If reading runs past that mark, the stated diagnosis is loose sorting of the mail rather than an overly tight layout. The skill that sets this target is inbox-manager, kept in the anthropics/knowledge-work-plugins repository on GitHub. Its digest format reference calls the digest "the product" of the skill and places the skill's other work upstream of that one deliverable.